**What changes in `cma-values.yaml` so that self-hosted Claude Managed Agents sandboxes on Kubernetes use the egress gateway?**

After the server's side is on, list the server's two Services with `kubectl -n cma-server get svc`. A new install names them `cma-server` and `cma-server-egress`, but use the names that the command prints. Set `egress.mode` to `gateway`, add a `gateway` block, and keep your other `egress` values:

```yaml
egress:
  mode: gateway
  gateway:
    serviceIP: 34.118.224.53   # the address chosen for the gateway
    serverService: cma-server
    serverEgressService: cma-server-egress
    apiServerCIDRs:
      - 203.0.113.10/32        # the cluster's API endpoint
```

Then upgrade the `cma` release:

```bash
helm upgrade cma kubernetes/chart --namespace cma -f cma-values.yaml --wait
```